**Connecting to an MCP server a client has never heard of**

For a Model Context Protocol (MCP) client to find and reach a remote server it did not previously know about, it needs a static description of who the server is and where to connect. That description lists `name`, `version` and `description` (optionally `title`, `icons`, `repository` and `websiteUrl`), gives the remote transport endpoints with their URLs, headers, variable templates and supported protocol versions, and may carry namespaced `_meta` data. SEP-2127, a Final proposal created on 2026-01-21, names this document the MCP Server Card.